**Trying a different toolset for a single Managed Agents run**

*Our shared coding agent on Claude Managed Agents works well. For one experiment I'd like different tools and maybe a different model. Must I edit the agent and then change it back? We use Go.*

No edit is needed. `Model`, `System` (the system prompt) and `Tools` are set on the agent object, which in Go is created with `client.Beta.Agents.New`. Those are the settings your sessions normally run with.

For the experiment, start a session with the `agent_with_overrides` form of `agent`. The values you override apply to that session only, so other sessions that reference the agent keep its stored configuration. The agent must still exist first, because the override form changes an existing agent's settings for one run. Look up the exact Go type for this form in the Go SDK repository instead of guessing it from the JSON name.